`ctrl+x` is reserved in Claude Code as a prefix for default chords (keystroke sequences) and becomes a single-key binding only when all of them are `null`, each in the context that defines it. This `~/.claude/keybindings.json` clears all six contexts and binds `ctrl+x` to `chat:newline`:

```json
{
  "bindings": [
    { "context": "Task", "bindings": { "ctrl+x ctrl+b": null } },
    {
      "context": "PermissionPrompt",
      "bindings": {
        "ctrl+x r": null,
        "ctrl+x ctrl+r": null,
        "ctrl+x y": null,
        "ctrl+x o": null
      }
    },
    { "context": "DiffPanel", "bindings": { "ctrl+x b": null } },
    {
      "context": "Pane",
      "bindings": {
        "ctrl+x left": null,
        "ctrl+x right": null,
        "ctrl+x up": null,
        "ctrl+x down": null,
        "ctrl+x x": null
      }
    },
    { "context": "PaneField", "bindings": { "ctrl+x x": null } },
    {
      "context": "Chat",
      "bindings": {
        "ctrl+x ctrl+k": null,
        "ctrl+x ctrl+e": null,
        "ctrl+x enter": null,
        "ctrl+x ctrl+a": null,
        "ctrl+x ctrl+s": null,
        "ctrl+x tab": null,
        "ctrl+x ctrl+=": null,
        "ctrl+x ctrl+-": null,
        "ctrl+x ctrl+_": null,
        "ctrl+x =": null,
        "ctrl+x -": null,
        "ctrl+x": "chat:newline"
      }
    }
  ]
}
```